After two construction companies merged, a developer combined their lists of claude.ai project IDs and ran a nightly job to put a site code on each project. Most requests succeed, but a steady group fails with `404`. Each company still has its own Claude Enterprise organization.

The job uses the Admin API project tag endpoints, in beta for eligible Claude Enterprise organizations, which set labels such as `cost_code` on projects. Requests for these projects, among others, return a `404` error:

- Projects that belong to another organization
- Deleted projects
- Projects protected with trusted devices
- Projects that claude.ai creates for a feature of its own

The first item is the likely cause for IDs from the other company's list. The developer can sort the remaining failures against the other three, remembering that the list isn't complete. Archiving doesn't explain a failure, because archived projects' tags can be read and set normally.